A cardiac biologist profiling heart tissue finds that many of his muscle cells devote a large share of their reads to genes from the cell's energy-producing organelles. A colleague tells him those cells are dead and should go, but he is not convinced.

Both have a point under the scverse QC guidelines in the single-cell-rna-qc skill of Anthropic's bio-research plugin. Mitochondrial content (MT%) is the percentage of a cell's counts that come from mitochondrial genes, and a high value indicates cell stress, apoptosis or lysed cells. The typical range is under 5% for most tissues, but up to 10-15% for metabolically active cells. The guidelines add that context matters: some cell types, with cardiomyocytes and neurons given as examples, naturally have higher mitochondrial content. For his cardiomyocytes, a value above 5% has to be read with that naturally higher level in mind.